# Should-Trigger and Should-Not-Trigger Queries Compared

To tune a skill's description, the skill-creator skill in Anthropic's claude-plugins-official repository first has Claude write 20 trigger eval queries. These are sample prompts that test whether Claude invokes the skill at the right times. They are saved as a JSON array:

```json
[
  {"query": "the user prompt", "should_trigger": true},
  {"query": "another prompt", "should_trigger": false}
]
```

The two kinds serve different purposes.

| | Should-trigger | Should-not-trigger |
|---|---|---|
| Count | 8-10 | 8-10 |
| Priority | Coverage | Near-misses |

**Should-trigger queries** express the same intent in different phrasings, some formal and some casual. The set includes requests where the user clearly needs the skill without naming it or the file type, some uncommon use cases, and situations where the skill competes with another one but should win.

**Should-not-trigger queries** are most valuable when they share keywords or concepts with the skill yet need something different. Skill-creator points to adjacent domains, ambiguous phrasing that would fool a naive keyword match, and contexts where another tool is more appropriate. It warns against obviously irrelevant negatives: "Write a fibonacci function" is too easy as a negative for a PDF skill and doesn't test anything.

Both kinds share one standard of realism. Each query must be something a Claude Code or Claude.ai user would actually type, concrete and specific, with details like file paths, the user's job or situation, column names and values, company names, URLs and a little backstory. Lengths should vary, some queries might contain lowercase, abbreviations, typos or casual speech, and the focus belongs on edge cases rather than clear-cut ones. "Format this data" and "Create a chart" are given as bad examples.